**`anthropic-beta` for cURL, `--beta` for `ant`**

`anthropic-beta` and `--beta` are the two places where command-line clients declare the preview files beta to a self-hosted Claude Managed Agents server. A cURL request puts the value in the header:

```text
anthropic-beta: self-hosted-files-2026-12-09
```

The `ant` CLI takes the same value through its option:

```text
--beta self-hosted-files-2026-12-09
```

For `ant` session commands, `--beta managed-agents-2026-04-01` has to be passed as well. Neither client should send the files beta to the hosted service, which refuses it.